**Where's the public plugin store? Can't find it in Claude Desktop. We're on Claude for Government.**

There isn't one in this deployment. Claude for Government ships without a public plugin marketplace. The plugins your organization uses are added by your administrators, and you find them by opening **Plugins** in the Claude Desktop sidebar.

Administrators can also choose to let users upload or create their own plugins, or add a marketplace from another source, but those options exist only if they have turned them on. If a plugin you were told about doesn't appear among the ones offered to you, the person to ask is your organization's owner.